**`MemoryStores.List` and `MemoryStores.Delete` under `client.Beta.Bedrock`**

`client.Beta.Bedrock.MemoryStores.List` calls GET /v1/memory_stores and returns the paginated `*pagination.PageCursor[anthropic.BetaManagedAgentsBedrockMemoryStoreListItem]`. `client.Beta.Bedrock.MemoryStores.Delete` takes a `memoryStoreID` string, calls DELETE /v1/memory_stores/{memory_store_id} and returns `*anthropic.BetaManagedAgentsDeletedMemoryStore`. Both are beta methods of the Anthropic Go SDK, and each one returns an `error` as its second value.

```go
client.Beta.Bedrock.MemoryStores.List(ctx context.Context, params anthropic.BetaBedrockMemoryStoreListParams) (*pagination.PageCursor[anthropic.BetaManagedAgentsBedrockMemoryStoreListItem], error)
client.Beta.Bedrock.MemoryStores.Delete(ctx context.Context, memoryStoreID string, body anthropic.BetaBedrockMemoryStoreDeleteParams) (*anthropic.BetaManagedAgentsDeletedMemoryStore, error)
```